**SDK names for Claude Tag domain entry fields**

The fields of a domain entry (a Bundle's allow or block entry) in the Claude Tag API, a beta for Claude Enterprise organizations, are spelled differently across SDK languages:

- `match` is `request_match` in Rust and `Match` in C# and Go.
- `methods` is `http_methods` in Ruby and `Methods` in C# and Go.
- `path_patterns` is `pathPatterns` in Java and PHP, and `PathPatterns` in C# and Go.
- `read_only` is `readOnly` in Java and PHP, and `ReadOnly` in C# and Go.
- `bundle_domain_id` is `bundleDomainId` in Java, `bundleDomainID` in PHP, and `BundleDomainID` in C# and Go.